**Decision guide: who produced this message in a Compliance API local session transcript?**

Messages from GET `/v1/compliance/apps/sessions/local/{local_session_id}/messages` carry a `provenance` field. Use it before attributing text to anyone.

**Is `provenance` null?** The content is verified. On an assistant message, Claude produced it during this session. On a user message, the client sent it in a user turn, though a person did not necessarily write it.

**Is the type `client_asserted`?** The client supplied this assistant content as conversation history. It is not verified as something Claude produced during the session. The `content` field shows what the model received, so it is suitable for reconstructing the model's input, but not for establishing authorship. User-role messages never have this type.

**Is the type `synthetic_marker`?** Neither party sent the message. The endpoint generated it, and its text names one of three causes:

- The prompt history diverged from what was captured.
- The request's `system` field was present but is not shown.
- Earlier turns that a request re-sent as history were withheld because they cannot be dated against the child organization's data-retention period. Only organizations with a finite retention period see this case, and it does not affect the request's new user input after its last assistant turn.

**Does either type show that the client altered the conversation?** Not by itself. A `client_asserted` message, and a marker reporting a mismatch with captured history, can each result from normal request or client processing as well as from client modification.